A comparison spanning several matters in the litigation-legal plugin of Anthropic's claude-for-legal repository depends on two things under the rules of the `matter-workspace` skill. One is an explicit request from the user; without a request for a cross-matter view, a skill keeps to its default of loading just the active matter. The other is a setting that allows files in different matter folders to be read at all, which is the `Cross-matter context:` flag in the practice-level CLAUDE.md turned to `on`.